**My gut says a 2% failure figure that's climbing fast deserves more worry than a steady 2%, even though the number right now is identical. Does the claude-tag-oncall plugin reason the same way?**

Yes. The checklists of its `incident-investigate` skill put it as "Trend beats level." Their example matches yours: a flat 2% is a different problem from 2% that is doubling every ten minutes. For that reason the checklists tell Claude to look at the last few data points and not just the current one. "Is it growing?" is the second of four questions they offer for estimating severity, after the breadth of user impact, and the guidance applies when the team's own severity definitions are missing or a level needs arguing for.